**I redeployed an older release of self-hosted Claude Managed Agents and it won't start against our database. The only workflow we tried had failed. What happened?**

The failed run counts. Dynamic workflows (beta) let an agent write a script that starts many agents, which the server executes as a workflow run. After the first run, successful or not, releases that predate dynamic workflows can't start on that database. To roll back to such a release, restore a backup taken before the first run, and accept losing every change made after it. On a server that hasn't had a run yet, you can prevent the first one by turning dynamic workflows off. They are on by default, and an agent with workflows can start a run unprompted.